**`claude-fable-5-2`, `claude-opus-5-6`, `claude-sonnet-5-6` and `claude-haiku-5-5`**

These four IDs select Claude Fable 5.2, Claude Opus 5.6, Claude Sonnet 5.6 and Claude Haiku 5.5 on Claude Models on Google Cloud (Anthropic managed), which uses the same model IDs as the Claude API. Earlier versions are listed too: `claude-fable-5-1` and `claude-fable-5` for Fable; `claude-opus-5-5`, `claude-opus-5`, `claude-opus-4-8`, `claude-opus-4-7` and `claude-opus-4-6` for Opus; and `claude-sonnet-5-5`, `claude-sonnet-5` and `claude-sonnet-4-6` for Sonnet.